A `plugin_marketplace` object in the Claude Enterprise Plugins API describes a marketplace that holds plugins. Its `id` carries the prefix `marketplace_`, and its `name` is fixed for the marketplace's lifetime. The `owner` field has the same shape as on the plugin object. The `source` field is `manual`, `github`, `gitlab`, or `public_git`. This excerpt shows those fields:

```json
{
  "type": "plugin_marketplace",
  "id": "marketplace_01VbNcMxZaSdFgHjKlQwErTy",
  "name": "engineering-tools",
  "owner": { "type": "organization" },
  "source": "github"
}
```